**Q: I inherited a project full of Voyage 3-era model names. What are their current counterparts?**

Four previous-generation Voyage AI text embedding models each line up with a latest-generation one:

| Previous generation | Latest generation |
| --- | --- |
| `voyage-3-large` | `voyage-4-large` |
| `voyage-3.5` | `voyage-4` |
| `voyage-3.5-lite` | `voyage-4-lite` |
| `voyage-code-3` | `voyage-code-4` |

Note that plain `voyage-4` follows `voyage-3.5`, while `voyage-4-large` follows `voyage-3-large`. All four older models have a context length of 32,000 tokens. Their embedding dimension, the length of each output vector, is 1024 by default, with 256, 512, and 2048 also available. The four newer models list the same figures. To see each older model's lifecycle status and recommended replacement, check "Model deprecations, lifecycle states, and support" in the MongoDB documentation.